Every time the dental lab's order-status service comes up in planning, the same objection stops it: Claude would be useful for answering "where is crown 4412?", but the service runs on an office machine and nobody wants to open a port to the internet for it. The tools are already packaged as an MCP server, a program that offers tools for Claude to call.

MCP tunnels on Claude Platform fit this case. Through a tunnel, Claude calls a private MCP server even though nothing is listening on a public port, so the lab's machine can stay closed to inbound traffic.

One step comes before any setup. MCP tunnels on Claude Platform are in research preview, and the developer has to request access at https://claude.com/form/mcp-tunnels in order to try them.